A team whose on-call has nothing to do with continuous integration can still use Anthropic's kit for running incident investigations with Claude. The CI flavor of that kit comes from its choice of worked example, a CI/build-infrastructure rotation, and is not a technical limit. Its README puts it directly: the kit is written for that setting, "but nothing binds it there." The project in question is the On-Call Kit, found on GitHub at anthropics/oncall-kit.